A startup CTO has watched AI tools build impressive weekend demos, yet her team spends nearly all its hours inside a mature product that real customers use. She wants evidence that the benefit carries over to that everyday code.

One data point comes from Zencoder, a company that builds AI agents for software engineering. According to Anthropic's Zencoder case study, Zencoder achieved double-digit productivity gains with the Claude Code SDK, which the same case study also calls the Claude Agent SDK. The gains came from enabling AI-first development on production codebases rather than only prototypes. The case study frames this as extending AI-first work to production repositories, the real-life code where developers spend most of their time. It states the result as "double-digit" without giving an exact percentage.